**Marking a Skill as one that Anthropic manages**

To use a ready-made Word Skill and not one built in-house, a Claude Messages API request has to state that the Skill is managed by Anthropic. It also gives the Skill's identifier and the version wanted. All three values travel in one small object, placed in the `skills` list of the `container` parameter. Written as a Python SDK argument:

```python
container={
    "skills": [{"type": "anthropic", "skill_id": "docx", "version": "latest"}]
}
```

The Anthropic-managed marker is `"anthropic"` in the `type` field, and its two companion fields are `skill_id` and `version`.